List cost, the figure that a Claude Managed Agents session budget limits, is computed continuously by the platform at public list rates. Model tokens count at the list price of whichever model served them. Web searches count at $10 per 1,000. The session's running time counts at $0.08 per hour. Once these three together reach the cap, the platform stops issuing new model requests.